**Q: How do I decide whether to have Claude Code print its answer or make an artifact? And what can it put on the page?**

Ask yourself whether terminal text suits the output. An artifact is a live, interactive page that Claude Code publishes to a private URL on claude.ai, and it fits when the result is easier to look at and interact with than to read line by line. As for content, Claude can draw on anything your session can reach. That includes your codebase and data it pulls through your connected tools, so one page can show what would otherwise take paragraphs to explain. Artifacts require a Pro, Max, Ultra, Team, or Enterprise plan, and other availability requirements apply.